**Q:** I want to give Claude the bash tool and the text editor tool from a Java app. Do I have to use the beta client for those?

**A:** You don't. The Claude API Java SDK has non-beta classes for both, `ToolBash20250124` and `ToolTextEditor20250728`. They follow the `Tool*` naming pattern and belong to `com.anthropic.models.messages`, the package used by `client.messages()`:

```java
import com.anthropic.models.messages.ToolBash20250124;
import com.anthropic.models.messages.ToolTextEditor20250728;
```

A second family of tool classes exists for the beta endpoint. Their names begin with `BetaTool`, and they are in `com.anthropic.models.beta.messages`. If some other feature moves your request over to `client.beta().messages()`, look among the `BetaTool*` classes there, because that path uses the beta package's types.